After a Claude Message Batch (Messages API requests handled asynchronously) has been created on the beta service in Go, the code that waits for it and reads its output stays on beta types too. Where standard code polls with `MessageBatchGetParams`, streams with `MessageBatchResultsParams` and matches `MessageBatchSucceededResult`, the beta code uses `BetaMessageBatchGetParams`, `BetaMessageBatchResultsParams` and `BetaMessageBatchSucceededResult`.

```go
stream := client.Beta.Messages.Batches.ResultsStreaming(ctx, batch.ID, anthropic.BetaMessageBatchResultsParams{})
defer stream.Close()
for stream.Next() {
    result := stream.Current()
    switch result.Result.AsAny().(type) {
    case anthropic.BetaMessageBatchSucceededResult:
        fmt.Println(result.CustomID, "succeeded")
    }
}
```